**I assumed Claude Desktop on 3P only talks to our inference provider, so one firewall entry should be enough. What am I missing?**

The inference provider accounts for one group out of five. For Claude Desktop on third-party (3P), the hosts to allow on a firewall are grouped as follows:

* Always required hosts
* Inference provider hosts
* Hosts for updates, telemetry, and services
* Hosts for optional features
* Hosts for updates inside the virtual machine

With Google Cloud's Agent Platform, Amazon Bedrock, or Microsoft Foundry, conversation content goes only to your configured inference endpoint, but the app makes other connections. By default it sends crash reports and product analytics, checks for updates, and fetches the model catalog from `downloads.claude.ai`. Managed configuration can turn these off, except `apt` updates on Linux and, with the Enterprise Admin Console, the model catalog.